The finance sheet for a floor-plan annotation tool estimates costs from per-token prices alone. The tool sends images to Claude Sonnet 4.6 and converts the positions it gets back into points on the original drawing. The lower price per token of Claude Sonnet 5.6 looks like a simple saving.

The token counts change too. Compared with Claude Sonnet 4.6, the same text produces about 30 percent more tokens on Claude Sonnet 5.6. From any starting model, compare token usage on a few whole requests, so the developer runs several real floor-plan requests on both models and records the totals.

Code coming from Claude Sonnet 4.6, Claude Sonnet 4.5, Claude Sonnet 4, or Claude Haiku 4.5 should also budget for more text and image tokens, and update any code that rescales image coordinates. The tool's position conversion is that kind of code.